Who pays is chosen request by request in an app whose customers have linked their Claude organizations, so you can route costs by feature. An ordinary Messages API call caused by a customer may be charged to that customer through Linked billing, in beta under Claude Platform OAuth. Some calls must stay on your own organization's bill, since marking them for the customer gets a 400: the ones that use billable code execution features. For an organization that Anthropic limits to billing customers, advice to pay for a request itself doesn't apply.